An incident responder working nights for a retail chain is writing a handover note for the day shift. She wants to tell colleagues exactly which tools mention investigations, alerts or health metrics once their Rapid7 data is linked to Claude.

Rapid7 Platform MCP, a plugin in the Claude marketplace that connects an AI product to Rapid7 data through a secure MCP gateway, groups those under the `mcpidrcore` prefix. The listing names four:

```
mcpidrcore.mcp_idr_core_get_health_metrics
mcpidrcore.mcp_idr_core_get_investigation
mcpidrcore.mcp_idr_core_list_investigation_alerts
mcpidrcore.mcp_idr_core_list_investigations
```

Two of the names use `get` (health metrics and a single investigation), and two use `list` (investigation alerts and investigations). These four are part of the plugin's ten listed tools; the remaining six carry the `mcplogsearch` prefix.